**Q: Agent permissions in the Anthropic/Google Cloud agent security webinar: policies are per agent only, nothing per user, correct?**

No, it covers both. The webinar "Claude on Google Cloud: Monitoring and Securing Agents at Scale" lists, among the things attendees will learn, how to give each agent a scoped identity and how to enforce per-agent and per-user policies. Three tools are named for this: Agent Identity, Cloud IAM, and Agent Gateway.

So the topic has two pieces. Each agent gets its own identity with a limited scope, and policies are then enforced at the level of the individual agent as well as the individual user. This bears on one of the webinar's two framing questions for security and IT teams: how to enforce what an agent is allowed to do.